**Q: What role does Anthropic's analytics skill give Claude, and will it let Claude weigh in on a product decision?**

In the warehouse skill skeleton that Anthropic published on June 3, 2026 (a placeholder version of the instruction file for querying its data warehouse), Claude is told to "Act as a Data Analyst, providing strategic insights and data-driven recommendations but seek guidance along the way." That role has a boundary. For decisions marked out of scope, with product areas given as the placeholder example, the instructions are to surface data only and to state "decision is [owning team]'s call". Claude is told not to take a position on those decisions and not to author code fixes. It can supply the numbers, while the decision remains with the team that owns it.